Eight steps make up a full onboarding into TRES Finance: wallet upload first, then data collection (the commit), balance validation, reconciliation, cost basis, export of unidentified addresses, import of contacts, and rollup rules last. They are meant to be worked through in that sequence. The skill that drives them in this order, within the TRES Finance plugin for Claude Code, is tres-onboarding.